**Q: What happens to `root-cause-capa` if system clocks are off?**

It can settle on the wrong cause. The `root-cause-capa` skill in the Claude for Manufacturing plugin works by placing sensor, inspection, production and maintenance data on a single timeline around an event. That timeline is only as good as the clocks behind it. The plugin's `time-config.md` reference warns that with misaligned clocks the skill produces a spurious correlation, presents it confidently, and closes the investigation on the wrong cause. The file gives this as one of two concrete reasons why timestamp alignment and shift definition are treated as the plugin's highest-risk correctness issues during onboarding.